# Claude Dashboards

Claude Dashboards is a product that Anthropic announced in beta on October 8, 2026. Anthropic's reasoning begins with a common obstacle: asking a question about company data usually means filing a ticket or writing SQL, so people wait or skip the question. Dashboards lets a user ask for the dashboard itself. Claude produces the first version, and the user decides what gets shared.

Work starts with a connection to the company's data platform, such as Amazon Redshift, BigQuery, ClickHouse, Databricks, or Snowflake. The user then asks a question in plain language. Claude pulls the answers from the data, builds the dashboard, and keeps it current as the data changes. Other connectors work too, so a user can request a dashboard of Salesforce opportunities.

Anthropic says the product works well for quick, exploratory questions, and offers as an example how this week's signups compare with last month's. The results can be checked in several ways. Each chart shows the query behind it and when its data was last refreshed. Clicking any number reveals the query that produced it, and the user can also ask Claude to explain it.

Dashboards operates alongside business intelligence (BI) and analytics tools. When a question calls for deeper analysis, the dashboard can go straight from Claude to Amplitude, Grafana, Hex, Mixpanel, Omni, Perplexity, PostHog, or Sigma, and the analysis continues there. Four more destinations were listed as coming soon at the time of the announcement: Databricks Genie, Looker, monday.com, and Tableau.